Claude Fable and Claude Mythos each have three models that support retrying a refused request on another model, the technique in which your code detects `stop_reason: "refusal"` and resends the request. The Claude Fable IDs are `claude-fable-5-2`, `claude-fable-5-1` and `claude-fable-5`. The Claude Mythos IDs are `claude-mythos-5-2`, `claude-mythos-5-1` and `claude-mythos-5`. Request settings still have to fit whichever model receives the retry.